**Q: Before I add DeepIP to Claude I'd like to read up on it. Where are the docs, and is there a privacy policy?**

Both are linked from the DeepIP listing in the Claude marketplace. The product documentation for DeepIP, an AI patent intelligence platform, is at https://docs.deepip.ai/ and the privacy policy is at https://www.deepip.ai/privacy-policy. Those two addresses are for reading and are different from the MCP (Model Context Protocol) URLs used to add DeepIP as a custom connector in Claude. The connector URL depends on region: `https://app.deepip.ai/mcp` for the United States and `https://app.eu.deepip.ai/mcp` for Europe. After adding the matching URL, a user signs in with a DeepIP account.